**Q: Does Dust's own engineering team use Claude Code, or does the company only offer Claude to customers?**

Dust's engineers use Claude Code themselves. Anthropic's case study on Dust, the European AI agent startup, describes three roles for it: a day-to-day coding partner, a GitHub Action that reviews pull requests, and a way to turn well-scoped tasks into PRs that are ready for review. One Dust engineer also built a skill that pulls company context from Dust mid-session. Claude Code is described as one of the tools driving the shift in Dust's engineering work from writing code toward directing, reviewing and orchestrating AI-generated output.